An afternoon went to waste at a knitting-pattern site: its developer submitted 15,000 pattern-rewriting requests to Claude in bulk, and all of them shared the same malformed field.

Two checks before submission guard against this on the Message Batches API, Claude Platform's asynchronous interface for large volumes of Messages requests.

The first is a dry run. Take one request with the same shape as those in the batch and send it through the Messages API, which responds immediately. A validation error shows up on one request, where it is quick to fix.

The second is the model. Every request in the batch must use a model that the Message Batches API supports, such as `claude-sonnet-5-6` or `claude-haiku-5-5`. When model names come from a config file, the developer should check each distinct value against the supported models list.